**Briefing for application developers: your part in ZDR on Amazon Bedrock**

If you maintain the code that sends Claude requests through Amazon Bedrock for your company's customers (end customers), an offer of zero data retention (ZDR) raises three questions about your work.

*What goes on each request?* On Amazon Bedrock, ZDR applies to a whole AWS account, and the traffic of eligible end customers is routed to that account. A request sent there for an eligible end customer carries that end customer's user profile ID, and the ID belongs in the request body. End customers who aren't eligible are served from another account that is not opted in.

*Do you have to wait for the terms?* No. Creating user profiles and sending their IDs requires no acceptance of the Platform Zero Data Retention terms, so you can build that path while the terms are still pending. A profile doesn't make an end customer eligible, though. Eligibility is checked separately.

*What may the product say?* Suppose you plan a label in your settings screen that reads "ZDR active". Two events must precede showing it: your Anthropic account team confirms that ZDR is on, and the eligible end customers' traffic moves to the ZDR account, in that order. Telling end customers any earlier isn't allowed.

Word the label with care as well. ZDR concerns the end customer's requests, and it doesn't cover the user profiles themselves. Text suggesting that the profile falls under ZDR would be inaccurate, even for an eligible end customer whose requests do get ZDR.